The design-space-explore skill, part of the Claude for Manufacturing plugin, lists five example requests that signal when it should be used: "explore the design space," "generate variants," "try different wall thicknesses," "run a parameter sweep," and "vary this and see what happens." All five describe the same task, which is producing multiple CAD variants in Autodesk Fusion from a model the engineer already has.